A session that ends after a single call would pay for a cache write that nothing ever reads, and a session that continues has its opening messages covered by the breakpoint on its second call. For those reasons, the reference agents in anthropics/commerce-agents send the first call, when there is no assistant message yet, without the rolling conversation marker. A developer who wants the marker off while debugging can use the `rolling_conversation_cache` setting.